**Which agents a workflow run's plan can use in Managed Agents**

A workflow run's plan in the Claude Managed Agents beta Sessions API can use saved agents, whose complete definitions are listed in `predefined_agents` as an array of `BetaManagedAgentsSessionThreadAgent`. A separate question is whether the plan can define its own inline agents, which do not get saved. That is answered by `inline_agents`, of type `BetaManagedAgentsMultiagentInlineAgents`. These two fields sit on the enabled workflows object, which has `type: "enabled"` and is named `BetaManagedAgentsSessionMultiagentWorkflowsEnabled`.